**Charts, diagrams, and interactive visuals in unified Claude**

In the unified Claude experience, chat and Claude Cowork are combined in one conversation, and Claude can build charts, diagrams, and interactive visuals right there in that conversation. You describe the visual you want in the message box, and Claude creates it. Unified Claude is available on Pro, Max, and Ultra plans across web, desktop, and mobile. Team and Enterprise plans get it where the **Chat and Cowork unified** setting is turned on.